**Claude in Chrome and remote control in Claude Science**

Claude in Chrome is unavailable in a Claude Science chat whose only machine is connected with remote control, the method that links a server, lab machine, or cluster over HTTPS. Disconnecting that machine doesn't restore it; the chat still can't use Chrome afterward. When you need Claude in Chrome, begin a separate chat for that work.